**The four statuses of a Managed Agents session thread**

Four values describe the status of a session thread in Managed Agents, under the Claude API's beta sessions API. Code that branches on a thread's status therefore has these cases to handle:

- `"running"`
- `"idle"`
- `"rescheduling"`
- `"terminated"`

The type that defines this set of values is `BetaManagedAgentsSessionThreadStatus`.